**The company CA and the "Your own CA" tunnel option**

Your company CA, the certificate authority that your organization already runs, does not belong in a Claude Enterprise MCP tunnel deployment. The "Your own CA" option places the CA key inside the deployment. On Docker Compose, anyone who can read `data/` can read that key. On Kubernetes, so can anyone who can read the namespace's Secrets. Create a CA for the tunnel only and use that one.